Many sessions can share one definition of name, model, system prompt and tools in Claude Managed Agents. That definition is the agent: reusable, versioned, and created ahead of any session because each session refers back to it. In Go the ordering is `client.Beta.Agents.New` with `anthropic.BetaAgentNewParams` during setup, then `client.Beta.Sessions.New` with the saved ID.

```go
// agent came from client.Beta.Agents.New during setup
session, err := client.Beta.Sessions.New(ctx, anthropic.BetaSessionNewParams{
    Agent:         anthropic.BetaSessionNewParamsAgentUnion{OfString: anthropic.String(agent.ID)},
    EnvironmentID: environment.ID,
})
if err != nil {
    panic(err)
}
fmt.Println(session.ID)
```